A backend developer needs his new AI agent to read from a database and call two outside services. The quick route is to paste in a long-lived secret string and reuse the password that the team's other jobs share.

Anthropic's guide "Zero Trust for AI Agents" rules out both. Static API keys and shared service-account passwords are among the first things an attacker with model-assisted code analysis will find, so they are no longer a legitimate entry point, not even at Foundation, the guide's minimum tier. The new baseline is short-lived, narrowly scoped tokens issued by an identity provider.

At Foundation, the guide says to implement OAuth 2.0 or similar token-based authentication, issue tokens with expiration measured in minutes, automate refresh without human intervention, and never embed credentials in code or configuration files. API keys with rotation policies should be treated as a known gap.